**A stopped export leaves a misleading hole**

When a scheduled export stops without anyone noticing, the timeline built from it has a gap, and that gap can pass for missing evidence when it is really missing data. Two instructions guard against this. Claude confirms how fresh each export is before using it for correlation, and the evidence appendix lists the window of time that every data source covers. Both instructions are in `inspection-to-capa`, a skill of Anthropic's Claude for Manufacturing plugin.